Four things have to be true before a score difference from an eval of a Claude API application can settle a decision. Statistical noise must not swamp the effect being sought. Cases used for iteration and cases held out for testing must represent one population. Switching off the component under study must lower the score. The reported figure must match a fresh calculation from per-case results. Together, these checks of noise floor, split, mechanism and headline answer the audit question "Can it detect the change you're after?"